**Focus and movement keys in the MCP Inspector TUI**

`Tab` and `Shift+Tab` move focus between the panes of the MCP Inspector TUI, the Inspector's terminal interface, along the order server list → tab bar → list → details. `Left` and `Right` switch tabs while the tab bar has focus, and a tab's own letter (such as `t` for Tools) also switches tabs. `Up` and `Down` depend on the focused pane: they select a server, move through a list or scroll the details. `Enter` selects an item, executes a tool or fetches a resource.